A robotics company starts Claude Code on its Linux hosts through an in-house launcher. After Aiko, the platform engineer, moved laptops to preinstalled SSH programs, she noticed new Claude Desktop sessions starting without that launcher.

Hosts with a corporate launcher in `processWrapper` need extra care when `sshHostProgramsPreinstalled` is on. First, these hosts need both programs preinstalled too: Claude Desktop's remote server and Claude Code. Second, Aiko must set `claudeCodeProcessWrapperEnabled` to `true` in the same machine-level profile or policy that holds `sshHostProgramsPreinstalled`. If the company uses a bootstrap server or the Enterprise Admin Console, `claudeCodeProcessWrapperEnabled` must be `true` in the bootstrap response or the console as well. Otherwise, new SSH remote sessions can start without the launcher. On a Linux device whose configuration file is a JSON export, the key goes at `workspace.claudeCodeProcessWrapperEnabled`.